When a dataset pairs a transcriptome from scRNA-seq with surface protein markers read out through antibody-derived tags (ADT), it is CITE-seq data. The RNA side supplies gene expression and the ADT side supplies the protein markers. Anthropic's Bio-Research plugin handles this pairing in its scvi-tools skill, whose `citeseq_totalvi.md` reference defines CITE-seq by these two components and analyzes them with totalVI.